**Supported `filter[]` dimensions on `/v1/organizations/analytics/artifacts`**

The `filter[]` parameter of the Claude API's Get Artifact Activity endpoint takes `dimension:value` entries for five dimensions:

- `artifact_type`: a canonical artifact MIME type such as `text/markdown`, or `other`.
- `is_shared`: `true` or `false`.
- `product`: the surface that created the artifacts.
- `rbac_group_id`: an RBAC (role-based access control) group.
- `user_id`: a tagged user id (`user_...`), as emitted in responses.

Naming any dimension outside this list returns a 400 error.